**I'd like my `checkout` hook to tag its logs with the session and maybe make an API call. Does the Claude Code self-hosted runner give the hook anything for that?**

It does. In self-hosted environments (public beta on Team and Enterprise plans), the `checkout` lifecycle hook, which replaces the built-in clone and fetch, receives:

* `CLAUDE_RUNNER_SESSION_ID`: the session ID in tagged `session_...` form, for logging and correlation.
* `CLAUDE_RUNNER_SESSION_UUID`: the same ID in canonical UUID form.
* `CLAUDE_RUNNER_API_BASE_URL`: the Anthropic API base URL for session-scoped calls.
* `CLAUDE_CODE_SESSION_ACCESS_TOKEN`: the session access token for those calls.

Behind a self-hosted Agent Proxy, the token is restricted. Register the runner directly if the hook needs to verify it, or to send it anywhere except a git fetch from Anthropic-managed git.